**I switched our Claude apps gateway to certificate client authentication and restarted it. How can I tell that it picked up the right certificate?**

Look in the boot log for the `oidc: client authentication private_key_jwt` line, which gives the certificate's subject, SHA-1 thumbprint and expiry:

```text
[gateway] 2026-10-01T23:07:40.512Z info oidc: client authentication private_key_jwt; certificate CN=claude-gateway, SHA-1 thumbprint DE92821854EE8BAA1D98C758FAA04AABE80B9F57, expires Oct  1 23:07:31 2027 GMT
```

Check that thumbprint against the one your identity provider (IdP) displays for the certificate you uploaded. Then ask one developer to sign in through the Claude apps gateway, which confirms that the IdP accepts the certificate. Certificate client authentication needs Claude Code v2.1.284 or later on the gateway server.